Pinning `inference_geo` is optional for an agent in Claude Managed Agents. The pin, placed in the agent's model configuration, fixes the geography that serves the agent's model requests. Leaving it out hands the decision to the workspace: an unpinned agent follows the workspace's default inference geo on each request. That default is the `default_inference_geo` setting in the Claude Console, so a workspace whose default is `"us"` has its unpinned agents follow `"us"`.